**A background job that calls tools but needs batch savings**

Suppose an unattended Claude API job looks up a customer record and an order history through tool calls before writing a report. If the application can gather those two inputs itself ahead of time, it can place them in one request and drop the back-and-forth. This pre-fetching step, known as flattening the tool loop, lets the job go through the Batch API. The exception matters: where receiving everything at once alters the way the model reasons about the task, the loop should stay as it is.